A date in a tool's description changes at midnight, a version string changes at deploy, and a refreshed token or live listing can change at any time. Each alters the tool definition that the Claude API receives, and Claude models with preserved thinking, Claude Fable 5.2 among them, check earlier reasoning against the tools as originally sent. Such a change is a re-render of the tool. The rule that prevents it is to freeze every description and schema text from a conversation's first request to its last.